`make openshell-settings` configures the gateway for the `openshell-policy` demo (anthropics/claude-quickstarts): proposals on, gateway auto-approval off, OCSF JSON on. Three services then run, each left going in its own terminal.

```sh
make dispatcher
make reviewer
make audit
```

The dispatcher is the `openshell` quickstart's poller and `on-work.sh`, with `dispatcher/hook.sh` deciding each session's policy. The reviewer decides every proposed rule, proof first and then the review mode. Audit collects each sandbox's denied decisions and its allowed ones, the evidence for promote and shrink. Finally `make demo` creates two sessions with your own credentials, from `ant auth login` or `ANTHROPIC_API_KEY`.